`cache_control` is the marker for a caching breakpoint in a model request, and a model gateway in front of a self-hosted Claude Managed Agents server has little room to add its own. The allowance follows `inference.provider`. With the default `anthropic` provider, the gateway should add no breakpoints. With the `gateway` provider, it may add at most one. A gateway that goes past its allowance can make some turns fail, so configure this before you restart the servers.